**Choosing the next move when a Managed Agents agent goes quiet**

A finished task, a pending approval and a reached budget cap each call for a different response from a Claude Managed Agents client. The first needs a new `user.message`. A blocked tool call needs a `user.tool_confirmation` or a `user.custom_tool_result`. The last is a pause at the session's budget cap. All of these surface as the same event type, `session.status_idle`, so the client inspects its `stop_reason` before acting. Sessions using async tools add a caveat, because a call there can be waiting for the client while no idle event is sent.